**How Claude learns what its click or keystroke did**

After typing into a text box or pressing a button on screen, Claude needs to find out what the action did. It gets that information from a screenshot, delivered immediately after every action. This act-then-look loop is how computer use works for Claude, and it is an example of environment inspection, meaning that Claude observes the results of its own actions. The feedback is essential to the feature, not optional.